`trade-study-report` is a skill in Anthropic's Claude for Manufacturing plugin that assembles existing scores into a ranked comparison of design options and a decision memo for an engineer to review, sign and defend. Two metrics are named for it. The first is design decisions per quarter, and the second is design cycle time.